**One MCP tool is missing while the rest of the server works**

A possible reason that Claude Code doesn't offer Claude one tool from an MCP server, while the server's remaining tools function normally, is name length. The limit applies to the full name, for example `mcp__<server>__<tool>`, so the server's name counts along with the tool's. Since v2.1.292, a tool past the API's maximum is omitted from what Claude Code sends to Claude. That maximum is the 128-character limit on MCP tool names.